The first request after a compaction, the point where a long conversation has just been summarized, was the cheap place for cache-breaking changes in Anthropic's August 24, 2026 triage-agent test on Claude Sonnet 5. Sessions that switched effort and added a tool on that request kept cache reads at 91% of prompt tokens, and their cache re-write costs stayed within $0.01 USD of sessions with no changes. An arm run the next day made the same two changes on the request that triggered the compaction, and cache reads dropped to 86%.